**I've tested eight Claude API configurations. How do I pick one for production?**

*I ran different effort levels and models through my eval. Now I have a spreadsheet and no obvious winner.*

Plot every configuration as a point, with eval score against cost per completed task, and take the Pareto frontier. The frontier is the set of configurations that no other one beats on both measures: anything off it has a rival that scores at least as well for less money, or scores better for the same money. Your production cutover decision reads from that frontier. Keep the cost axis per task, because per-token prices mislead. A model with a higher sticker price can finish the job in fewer turns, while a cheaper one that fails still bills its tokens and then the retry.